**Approving again on a connection with no refresh token**

Approving again with the same `scope` gives you a new access token when a customer's active connection has no refresh token. In that situation, in Linked billing on Claude Platform OAuth (beta), don't unlink the customer. A connection has a refresh token if the customer approved `offline_access`. One exception applies: if an access token leaked, unlink the customer first, because a new approval doesn't revoke the leaked token.